**Q: I'm seeing user-type messages with tool results in my TypeScript Agent SDK stream, and some come from subagents. How do I tell whose they are?**

Check `agent_id`. An `SDKUserMessage` produced by a subagent, for instance the `tool_result` of a tool call that subagent made, includes this field, and it identifies the subagent. It requires Agent SDK v0.3.292 or later.

The field means the same thing as on `SDKAssistantMessage`: main-thread messages don't have it, its value matches the `task_id` on the subagent's `task_started` and other task events, and it stays the same when the subagent is resumed. For a nested subagent, it names the nested one and not its spawner. Match on `agent_id` instead of pairing `parent_tool_use_id` with a task event's `tool_use_id`, since those diverge after a resume.